**Q: How do I switch on compaction for a Claude conversation from C#? I'm new to the SDK and can't tell which endpoint it needs.**

Compaction is a beta feature in the Anthropic C# SDK, so it goes through `client.Beta.Messages.Create`. The request needs the beta flag `compact-2026-01-12` in `Betas` and a `BetaCompact20260112Edit` in the `Edits` list of `ContextManagement`. Below, `messages` is your conversation history:

```csharp
using Anthropic.Models.Beta.Messages;

var betaParams = new MessageCreateParams
{
    Model = "claude-opus-5-6",
    MaxTokens = 16000,
    Betas = ["compact-2026-01-12"],
    ContextManagement = new BetaContextManagementConfig
    {
        Edits = [new BetaCompact20260112Edit()],
    },
    Messages = messages,
};
BetaMessage resp = await client.Beta.Messages.Create(betaParams);
```

`MessageCreateParams` here is the beta namespace's type, even though it has no `Beta` prefix. The result is a `BetaMessage`.